**Q: Am I right that the bottom of a Claude for Manufacturing report tells you which skill made it?**

Yes. In the Claude for Manufacturing plugin's house artifact style, the footer of an artifact (an HTML page that a skill produces) names the skill that generated it. The footer is meant to be quiet and small, and it is set in `--text-xs`, one of the style's CSS custom properties. The style guide, `shared/artifact-style.md`, shows this pattern, with the skill name `data-consolidate` in bold followed by a dash and the word Manufacturing:

```html
<footer class="page-footer">Generated by <strong>data-consolidate</strong> — Manufacturing</footer>
```